Microsoft Foundry comes in two hostings, and extended thinking through the Messages API differs between them:

| Hosting | Available | Deprecated |
| --- | --- | --- |
| Hosted on Azure | Claude Haiku 4.5 | None listed |
| Hosted on Anthropic | Claude Opus 4.5, Claude Haiku 4.5 | Claude Opus 4.6, Claude Sonnet 4.6 |

Extended thinking is the legacy setting that gives Claude a reasoning budget through `thinking.type: "enabled"` and `budget_tokens`. Adaptive thinking is recommended for any model that accepts it.